A back-office specialist is tidying up client records after her firm took on several new households. She wants to review how accounts are set up: cost basis choices, document preferences and any standing authorizations on file.

Because the firm custodies with Schwab Advisor Services, she can look to the Schwab Advisor Services connector for Claude. It lists preferences and authorizations with four tools:

```
schwab-as-list-costbasis-preferences
schwab-as-list-document-preferences
schwab-as-list-preferences-and-authorizations
schwab-as-list-standing-authorizations
```

Two are named for a single kind of preference, cost basis and documents. One names preferences and authorizations together, and one names standing authorizations. A related get tool, `schwab-as-get-standing-authorization-detail`, is also among the connector's tools. The connector's access to Schwab Advisor Center information is read-only, so she can review these settings through Claude but cannot change them there.